**Run order in a Claude API effort sweep**

An effort sweep replays a sample of Claude API requests at several `output_config.effort` settings. Its run order matters: finish every sample request at one setting before beginning the next setting, and keep the order of requests stable. This makes prompt cache reads comparable across settings. If the cache meters still differ materially from one setting to another, state that in the results and weight the comparison toward output-side cost.